Retrieval augmented generation (RAG) for projects is a feature of the Claude apps that is available on paid plans: Pro, Max, Ultra, Team, and Enterprise. It lets a project hold far more knowledge than fits in the context window, because Claude searches the uploaded files for the relevant parts instead of loading everything at once. Subscribers on any of those five plans get the feature without setting it up.